**`prefix_mismatch_behavior`: what omitting it means**

`prefix_mismatch_behavior` is a Claude API request field tied to the preserved-thinking check, which verifies that a replayed `thinking` block still matches the conversation before it. Setting the field opts the request in to enforcement. When it is absent on Claude Fable 5.1, Claude Opus 5.5, Claude Sonnet 5.5 or Claude Haiku 5.5, a failing request might get a 400 and might not, and neither result predicts the next request. Anthropic's guidance is to keep history append-only or set the field; code that does neither should handle both outcomes.